Noor set up a spare home server to run Claude Code with a token she pasted in once, so she never has to sign in there. Her locally configured tools work, but the connectors from her claude.ai account don't appear and she can't start a Remote Control session.

These are limits of the long-lived token that `claude setup-token` generates and that is set as `CLAUDE_CODE_OAUTH_TOKEN`. Although it authenticates with her claude.ai account, it can't establish Remote Control sessions and it can't fetch claude.ai connectors. MCP servers that she configures locally continue to work, which explains why those tools respond.

The token suits CI pipelines and scripts that lack browser login. On the server, Noor can keep relying on local MCP servers, but this token won't provide connectors or Remote Control.